Two cutoff dates are published for Claude Opus 4.7, and they match: the reliable knowledge cutoff is January 2026 and the training data cutoff is January 2026. The reliable knowledge cutoff is the date through which a model's knowledge is most extensive and reliable. Both dates precede the release of Claude Opus 4.7, which took place on April 16, 2026.